A freelance bookkeeper wants his JavaScript program to generate invoices as new PDFs. He has no template file to start from, and the invoices must be A4 with both regular and bold text.

With pdf-lib, a JavaScript library for creating and modifying PDF documents, he starts from an empty document. Anthropic's PDF skill reference in the anthropics/skills repository opens its invoice example this way:

```javascript
import { PDFDocument, rgb, StandardFonts } from 'pdf-lib';

async function createPDF() {
    const pdfDoc = await PDFDocument.create();

    const helveticaFont = await pdfDoc.embedFont(StandardFonts.Helvetica);
    const helveticaBold = await pdfDoc.embedFont(StandardFonts.HelveticaBold);

    const page = pdfDoc.addPage([595, 842]); // A4 size
    const { width, height } = page.getSize();
}
```

`PDFDocument.create()` and `embedFont()` are both awaited. Passing `[595, 842]` to `addPage` gives an A4 page. `page.getSize()` returns the width and height, which the example then uses to position text and shapes.